**Q: The Teaching AI Fluency course mentions "authenticity." I assumed that meant making sure the student wrote the work without AI. Is that right?**

No, the word means something else there. In Claude Academy's Teaching AI Fluency course, authenticity is a principle of assignment design: the assignment should mirror real-world AI collaboration. The lesson "Designing assignments for AI Fluency" puts this into practice in its exercise, where you work with an AI to check that your assignment reflects how AI collaboration happens in your own field. You also build in genuine problems where partnering with AI adds value. Authenticity sits alongside two other principles in that lesson, iteration and pedagogical transparency.